# Design Note: Threats Behind the MCP Installation Consent Dialog

**Context.** SEP-1024 (created 2025-07-22) is a Final Model Context Protocol (MCP) proposal about clients that install local MCP servers with one click. It observed that the MCP specification of that time placed no explicit security requirements on client-side installation flows. Malicious actors could therefore execute arbitrary commands on user systems by distributing crafted server configurations through links or social engineering.

**Attack vectors.** The proposal listed four:

| Vector | What goes wrong |
| - | - |
| Silent command execution | The client automatically runs embedded commands with no user review or consent. |
| Lack of visibility | Users cannot see what is executed on their systems, which opens the way to data exfiltration, system compromise and privilege escalation. |
| Social engineering | Users grow comfortable running anything labeled an "MCP server" without proper scrutiny. |
| Arbitrary code execution | Attackers embed harmful commands in server configurations and spread them through legitimate channels: repositories, documentation and social media. |

The last row means that a familiar distribution channel is not evidence that a configuration is safe.

**Decision.** SEP-1024 made consent dialogs mandatory for clients that support one-click local server configuration.

**Trade-off.** The choice balances security with usability. A dialog adds friction to configuring an MCP server, and in return it prevents potential breaches from silent command execution.

**Remaining risk.** Users may still approve a malicious command despite the warning, and advanced attackers may craft commands that appear legitimate. For present-day requirements, the current MCP specification and its changelog take precedence over the proposal.